A tooling engineer wants to write a script that reads an agent's incident results, so she needs the exact shape of the file. In Anthropic's "Ship Your First Managed Agent" workshop (repository anthropics/cwc-workshops), the `incident-triage-runbook` skill gives the template that the agent fills in and saves to `/workspace/findings/<INCIDENT_ID>.json` when it has been handed an incident id:

```json
{
  "incident_id": "INC-0000",
  "service": "checkout",
  "title": "one line, what users saw",
  "root_cause": {"ref": "<sha or component>", "summary": "one sentence on the mechanism"},
  "timeline": [{"time": "14:31:18", "event": "what happened"}],
  "evidence": ["one fact per line, with the number or timestamp that proves it"],
  "ruled_out": ["what you checked that turned out not to be the cause, and why"],
  "impact": {"metric": "p99_latency_ms", "baseline": 65, "peak": 3640, "unit": "ms"},
  "fix": "the immediate remediation",
  "caused_by_incident": null
}
```

The template has ten top-level fields. `root_cause` and `impact` are objects, `timeline` is a list of `time` and `event` entries, and `evidence` and `ruled_out` are lists of strings. `title` describes what users saw in one line, and `fix` holds the immediate remediation.